Custom widgets in Claude for iOS, which Claude makes in a chat for an iPhone or iPad and which are in beta on the Pro, Max, and Ultra plans, come with an instruction about sensitive values. Claude is told not to show passwords, bank numbers, card numbers, or government ID numbers in a widget. Text that comes from a connected app can still display one of them.